One deployment identity serves both the staging and production copies of a crop-disease advice service. The developer set up a single access rule spanning the two workspaces, and now has to tell each pipeline job which one it should work in.

With the Anthropic Terraform provider on the Claude API, that choice belongs in the federation profile. This is the file, saved as `configs/<name>.json` in the configuration directory, that names the federation rule, service account, organization, and identity token file. When the rule covers all workspaces or more than one, the profile file's `workspace_id` setting names the workspace to use.

The developer can write two profiles, `configs/staging.json` and `configs/production.json`, that name the same rule and carry different `workspace_id` values. Each job then selects its own by setting `ANTHROPIC_PROFILE` to `staging` or `production`.